A reach report at a consulting firm prints a viewer count for every Claude artifact, including ones shared with the entire organization, and the numbers confuse the partners. Elias, who wrote it, copies `new_user_count` straight from the Compliance API feed (GET `/v1/compliance/activities`).

On a `claude_artifact_sharing_updated` activity, these counts measure explicit allowlists only. `previous_user_count` and `new_user_count` give the number of accounts on the read allowlist before and after the change. `previous_write_user_count` and `new_write_user_count` do the same for the write allowlist. Each count is meaningful only when its corresponding mode is `users`: `previous_mode`, `new_mode`, `previous_write_mode` and `new_write_mode` respectively.

```python
readers = activity.get("new_user_count") if activity.get("new_mode") == "users" else None
writers = activity.get("new_write_user_count") if activity.get("new_write_mode") == "users" else None
```

With this Python guard, rows in other modes can display the mode name instead of a number.